How much did Claude Opus 5.5 think about one short architecture question? It depended on a request setting. Across three runs, the model used 2,958–6,427 thinking tokens at the top level, `max`, and 234–275 one step down at `xhigh`. At `high` the span was 19–116, at `medium` 77–97 and at `low` 14–16. The setting is effort, which controls tokens spent per response in the Claude API, and the data is Anthropic's example effort sweep. Counts for other prompts and models will depend on those prompts and models.